**Deploying an embedding model on AWS for RAG with Claude**

A team building retrieval augmented generation (RAG) with Claude may want to deploy its embedding model on AWS. It subscribes to a model package, accepts the terms and obtains the Product ARN that matches its region. Next it creates a JupyterLab space in SageMaker Studio, then uploads the vendor's notebook and works through it. This is the AWS Marketplace route for Voyage AI embeddings, as recorded on July 2, 2024 in the evaluation answers of the Claude Cookbook's RAG guide.